At a small agency, Ingrid oversees three client projects, each built on a different front-end framework. She wants a single source of web best practices for her team's coding agent, not a separate one for every stack.

The Modern Web Guidance plugin in the Claude marketplace works across frameworks, with React, Vue and Angular named as supported examples. Its guidance is framework-agnostic, meaning it is not tied to any one framework. The plugin adapts that general guidance to the user's specific setup. For Ingrid, the same plugin can serve the React storefront, the Vue dashboard and the Angular booking tool. A developer asking about the Popover API on the Vue project gets the guidance adapted to that setup, and a colleague asking on the React project gets it adapted to theirs.